**Creating an access group for each new department**

A university's research computing office opens a new lab every few months. Yuki, its systems administrator, wants a script that checks which access groupings already exist in the Anthropic organization and sets up a fresh one for the incoming lab.

RBAC (role-based access control) groups fit, and the Anthropic TypeScript SDK manages them under `client.organization.rbacGroups`. `client.organization.rbacGroups.list({ ...params })` sends GET /v1/organizations/rbac_groups and returns `RBACGroupsPageCursor`, a page of groups she can check for duplicates. `client.organization.rbacGroups.create({ ...params })` sends POST to the same path, /v1/organizations/rbac_groups, and returns the new `RBACGroup`. Neither method takes an ID; each accepts only a params object.

```ts
// client is the Anthropic SDK client
const existing = await client.organization.rbacGroups.list({ ...listParams });
const group = await client.organization.rbacGroups.create({ ...createParams });
```